A support lead keeps noticing that trouble shows up in alert threads well before engineering formally calls it an incident. She would like evidence before raising it at the ops review.

The `handoff` skill in Anthropic's On-Call Kit has Claude report this gap every week as "Intake health" in the handoff message. It gives the median and the worst time from symptom onset to incident declared for that week. Onset comes from the alert/thread timeline, and declaration comes from the incident record.

The skill offers a case: if incidents routinely run 40 minutes before anyone declares one, "that's the process finding of the week". Its reason is that "you can't fix an intake path you don't measure." The support lead can take both figures from the week's handoff into her review.